**Interview questions on Claude tool streaming, with model answers**

A hiring panel for a role that builds on the Claude Messages API might use these prompts.

**1. You log the first event of a streamed tool call. Which arguments does it show?**
None. `content_block_start` for a `tool_use` block holds only the placeholder `input: {}`. The arguments follow as `partial_json` strings in `input_json_delta` events, and the client concatenates them and parses the result once the block closes.

**2. A teammate sets `eager_input_streaming` to `true` on a tool. How much accumulation code gets rewritten?**
The joining logic stays as it is, since standard and fine-grained tool streaming share one accumulation contract. A strong candidate adds what did change: the server stops validating fragments, so the client may no longer treat the joined string as valid JSON and has to guard the parse.

**3. The interface shows tool input live. Does that force hand-written assembly?**
It does not, because displaying fragments and assembling them are separate concerns. Where an Anthropic SDK offers an accumulator helper, the code can react to each fragment and let the helper build the complete input. Manual accumulation is for SDKs lacking a helper and for cases that call for full control over how the input is put together.

**4. The assembled input does not parse. What goes back to Claude?**
The tool cannot run on invalid or incomplete JSON, so the next request carries a `tool_result` block with `is_error` set to `true` that reports the failure.

**5. Is there a call that should get no such report?**
Yes, a strict tool call whose block stays open with its input cut short. The application sends no error result for it and leaves the call out of its next request.